**I'm writing types for the Managed Agents workflow events. Can `workflow_run_id` be a required string on all of them?**

Make it nullable on `workflow_run.error`. In Claude Managed Agents (beta), that event serves two cases for dynamic workflow runs: an error in a run that exists, and a start that the server refused. In the second case no run was created, so `workflow_run_id` is `null`. One example is a start at the open-run limit (10 by default), refused with `max_workflow_runs_error`.

In Python, with the event parsed into a dict:

```python
def describe_error(event):
    run_id = event["workflow_run_id"]
    err = event["error"]
    if run_id is None:
        return f"start refused: {err['type']}"
    return f"run {run_id} error: {err['type']}"
```

When the id is present, go on tracking that run until `workflow_run.status_ended` arrives.